Viktor, a QA engineer, is writing tests for a service that enrolls employees in Workspaces. He wants a mock reply so that the tests run without calling the live API, and he needs it to resemble a real success.

The service calls the Claude API's Create Workspace Member endpoint (beta, `POST /v1/organizations/workspaces/{workspace_id}/members`). A successful call returns HTTP 200 with a body like this:

```json
{
  "type": "workspace_member",
  "user_id": "user_01WxYzAbCdEfGhJkMnPqRsTu",
  "workspace_id": "wrkspc_01AbCdEfGhJkLmNpQrStUvWx",
  "workspace_role": "workspace_admin"
}
```

In this example the user ID starts with `user_` and the workspace ID starts with `wrkspc_`, which makes it easy to spot a test that swaps the two. Viktor saves the JSON as his fixture, sets the mock's status to 200, and asserts that his service reads all four fields.